# Request to the network and PKI teams: prerequisites for our claude.ai MCP tunnel

**Background.** We are deploying an MCP tunnel for Claude Enterprise so that members can use an internal Model Context Protocol (MCP) server from claude.ai. The deployment, called the tunnel stack, is a few containers built from images that Anthropic publishes. We need one action and two decisions.

**Action for the network team: permit outbound connections.** The stack needs to connect out from the network where it runs. Its `tunnel-client` container opens those connections to Anthropic with a connect token and stays connected, and Claude's requests come to us along that path. Please compare our egress rules with Anthropic's network requirements for tunnels, which list hostnames, ports and forward proxy settings.

**Decision for the network team: direct or proxied.** If this segment sends its outgoing traffic through an HTTP forward proxy, we can keep that arrangement, because the stack is able to reach Anthropic through one. This forward proxy is a different thing from `mcp-proxy`, the container in the stack that matches each request's hostname to a route leading to an MCP server.

**Decision for the PKI team: who issues the certificates.** `mcp-proxy` has a server certificate, signed by a certificate authority (CA). There are two supported ways to get them:

1. The `setup` component creates both and adds the CA to the tunnel with a setup token. In this mode it uses the tunnel certificate API, which is in beta.
2. We supply our own certificates, and `setup` then doesn't use that beta API. Our CA and our server certificate would each have to meet Anthropic's certificate requirements for tunnels.

Please tell us which option you prefer before we schedule the install.